**Got a 400 reading `this endpoint is not supported for this organization type` on the plugin endpoints. What else lands in 400?**

That message means your organization isn't a Claude Enterprise organization, the only kind the Plugins API serves. The API also returns `400` for invalid input, for an operation that doesn't apply to the plugin or marketplace in question, and for a query parameter the endpoint doesn't recognize.

More causes apply to a request that does not send the `ce-plugins-2026-09-01` beta. Such a request gets `400` if:

- its `anthropic-version` header is missing or invalid,
- it sends a beta that the API doesn't recognize,
- it sends a beta your organization has no access to, or
- it sends two betas that conflict.